"Should we just force every Helm run, to be safe?" suggests a teammate at a music-lesson marketplace that is preparing its self-hosted Claude Managed Agents sandboxes for a Google Kubernetes Engine (GKE) upgrade. The move to the Agent Sandbox `v1beta1` API calls for forcing in one specific case.

Run the sandbox chart's `helm upgrade` without the flag first. Add `--force-conflicts` when the upgrade failed and its only problem was a conflict on `.spec.replicas`. Then repeat the entire environment-switch step from the top directory of the server's release archive: delete the warm pools, upgrade the chart, and restart the deployments.

```bash
kubectl -n cma delete sandboxwarmpools --all
helm upgrade cma kubernetes/chart --namespace cma -f cma-values.yaml --wait --force-conflicts
kubectl -n cma rollout restart deployment
```

Substitute the environment's own namespace, Helm release, values files and `--set` options, and go on only once the upgrade succeeds.